Yuki's internal web app launches Claude Code in the background. While marketplace plugins install before the first turn, she has nothing to show users but a spinner, and she wants real progress on screen.

When the environment variable `CLAUDE_CODE_SYNC_PLUGIN_INSTALL` is set, Claude Code emits `system/plugin_install` events while marketplace plugins install before the first turn. In the `stream-json` output of a non-interactive `claude -p` run, each one has `type` `"system"`, `subtype` `"plugin_install"`, a `status`, a unique event identifier `uuid`, and the `session_id` of its session.

With the variable set, this filter prints the status of each event:

```bash
claude -p "Explain recursion" --output-format stream-json --verbose --include-partial-messages | \
  jq -r 'select(.type == "system" and .subtype == "plugin_install") | .status'
```

Yuki can feed those events to her own interface. They can arrive ahead of the `system/init` metadata event.